Leaving the judgment to the owner means giving figures rather than verdicts. "USD 4,200 from Acme, 23 days overdue" beats "some concerning receivables" because it has a name and an amount, and a revenue figure with its change replaces a phrase such as "revenue is healthy." Where a section has no news, the words "No material changes" are enough. Anthropic sets these writing rules for Claude in the business-pulse skill, which ships in the small-business plugin of the anthropics/knowledge-work-plugins repository.